Insurance companies receive a high daily volume of support tickets, and sorting them by hand can be slow and inefficient. One worked scheme divides them ten ways. Two categories concern billing (Billing Inquiries and Billing Disputes) and two concern claims (Claims Assistance and Claims Disputes). The other six are Policy Administration, Policy Comparisons, Coverage Explanations, Quotes and Proposals, Account Management, and General Inquiries. This label set is the one used by the ticket classifier in "Classification with Claude", a Claude Cookbook guide published on May 19, 2024.